Without access to Slack, email, the calendar, documents or external press, writing a company newsletter becomes mainly a matter of polishing what the user supplies and fitting it to the format. Claude may ask the user which things to cover, and may say plainly that granting access would improve the results. This fallback is laid out in company-newsletter.md, a guide in the internal-comms skill of Anthropic's anthropics/skills GitHub repository.